**Keeping unrelated pools out of an any-identity rule**

Suppose a Google Cloud project inside a VPC Service Controls perimeter already contains several workload identity pools, and you don't want all of them reachable by any token sender. Allowing Claude Tag's token exchange there would let anyone send tokens to each of them, because Google requires the `sts.googleapis.com` ingress rule to use `ANY_IDENTITY`. The way around this is to create the pool for the Claude Tag Google Cloud identity connection in a project of its own.